**Ten-second memory sync with deletions logged only**

Suppose a self-hosted Claude Managed Agents (beta) worker should refresh memory stores at 10 s intervals, faster than the 15 s default, while only recording the deletions it would make. Two `EnvironmentWorker` options produce that result, spelled differently in each SDK.

Go:

```go
environments.EnvironmentWorkerOptions{
	Workdir:             "/workspace",
	MemorySyncInterval:  10 * time.Second,
	MemorySyncDeletions: environments.MemorySyncDeletionsLogOnly,
}
```

TypeScript:

```typescript
new EnvironmentWorker({
  client, environmentId, environmentKey,
  workdir: "/workspace",
  memorySyncIntervalMs: 10_000,
  memorySyncDeletions: "log_only",
})
```

Python:

```python
EnvironmentWorker(
    client, environment_id=..., environment_key=...,
    workdir="/workspace",
    memory_sync_interval=10,
    memory_sync_deletions="log_only",
)
```